Whether a phone number is valid, which carrier it has, what its line type and country are, its VoIP status and its porting details can all be checked by Claude through a phone number lookup. Every such lookup is a paid one. The feature belongs to the Sent messaging connector in the Claude marketplace, where the tool is named `numbers.lookup`.